# Availability of the Admin API for project tags

A project tag is a label that an organization attaches to a claude.ai project, for example `cost_code` set to `CC-4410`. Reports then group Claude Enterprise usage and cost by that label, so a finance team can see what each cost center spent. The Admin API lets an organization's own systems read and set these tags.

This part of the Admin API is in beta, under the beta header `ce-project-tags-2026-10-09`. It is offered to eligible Claude Enterprise organizations, so being on Claude Enterprise does not by itself establish access. The eligibility question is answered in the Claude Help Center, in the article "Track spend by cost code with project tags". An organization that qualifies already has access: there is no setting to switch on first.

Once access is settled, the next question is which projects the endpoints accept. claude.ai has two kinds of project, and the project tag endpoints handle both:

- **Classic projects** bundle chats. Their IDs begin with `claude_proj_`.
- **Projects in the new projects experience** are each one ongoing conversation in which Claude coordinates related work. Their IDs begin with `chan_`.

Either form of ID goes in the same position in a request. An integration can therefore use one code path for both kinds.

Archiving a project does not put it out of reach. Its tags can be read and changed through the same endpoints, in the same way as the tags of a project that is not archived.